An open-source contributor finds that her proposal about server notifications in the Model Context Protocol (MCP) was closed without a vote, and she wonders whether a few people can do that. She also suspects that the same few could dictate the technical design.

The decision rights of the MCP Tasks and Events Working Group answer both points. WG Leads act autonomously on three matters: meeting logistics and scheduling, proposal prioritization within the group, and triage and closure of in-scope SEPs, which are MCP specification proposals. Triage and closure carry a condition that the other two lack: they need a documented rationale. So the Leads could close her in-scope SEP on their own, and she should look for the recorded reason. Her second suspicion doesn't hold, because technical design within scope is decided by WG consensus rather than by the Leads alone.